A tutoring app has a slider for how much the assistant may reason before answering, plus a "restore default" button. After an upgrade the button does nothing: the last slider value stays in force. The developer's reset had been to send the request with the number left out.

The app drives sessions through the Claude Agent SDK for TypeScript, using the `set_max_thinking_tokens` control request to set the session's thinking budget. Version 0.3.283 changed what a missing value means. Omitting `max_thinking_tokens` now leaves the session's thinking budget unchanged. Resetting to the session default takes an explicit `null`:

```ts
max_thinking_tokens: null
```

The developer's fix is to have the button send `null` in that field, and to make sure his request-building code does not strip the null value before sending.